**Our platform team has to deploy an MCP tunnel in Claude Enterprise. Where do the knobs live? I assumed it was all toggles in an admin screen.**

Look at what you deploy instead. The tunnel stack, meaning the components you run in your own network for an MCP tunnel, is configured through two kinds of settings: proxy settings and chart values.

The stack includes its own proxy, `mcp-proxy`, which connects to your MCP servers as configured in your routes. Chart values matter for the Helm deployment on Kubernetes, one of the two setup paths alongside Docker Compose on a Linux host. Anthropic's Configuration reference for MCP tunnels in Claude Enterprise covers both the proxy settings and the chart values, so check exact setting names there before you edit your deployment.